**We do document analysis, no coding and no agents. The work needs real judgment. What effort fits on Claude Opus 4.7 versus Claude Opus 4.8?**

Use `high` on both, which is also their Claude API default for `output_config.effort`. On Claude Opus 4.8, `high` is the level for most intelligence-sensitive workloads outside coding and agentic work. On Claude Opus 4.7, treat `high` as the floor for most such workloads.

Moving away from it has conditions. With Claude Opus 4.7, `medium` is meant for cost-sensitive workloads, and `max` is warranted only when your evals reveal measurable headroom at `xhigh`. With Claude Opus 4.8, go down to `medium` or `low` only after you have measured on your evals that the lower level keeps quality intact.